In an ordinary Claude Code session, Claude requests tool calls such as Bash, Read, or Edit directly, looks at each result, and then picks its next move. There is a second way to work, in which several tool calls happen in a single step because Claude writes JavaScript that makes them and Claude Code executes that script within the session. That second way is called Code Mode. It is experimental, it stays off unless turned on, and it works with Claude Opus 5.5, Sonnet 5.5, Haiku 5.5, Fable 5.2, and later models.